**Worked Example: Tightening a Podcast Episode with the Descript Plugin for Claude**

Suppose a host has recorded a conversation that runs long, includes a repeated take, and has background noise. The Descript plugin for Claude, a video and podcast editor directed from Claude, lists features for each of these problems.

*First request: speech cleanup and length.* The host can use one of the prompts that the plugin's marketplace listing suggests: "Remove the ums and long pauses, then cut this to 3 minutes." Removing filler words and long pauses is part of the plugin's audio cleanup feature.

*Second request: noise.* Background noise falls under the same feature. Descript reduces it with Studio Sound, so the host asks for that to be applied to the recording.

*Third request: content cuts.* The plugin supports editing by transcript, which means that a section can be identified by what was said in it. The host asks Claude to remove the retake and to trim the intro, both of which are listed examples of this kind of edit.

*Fourth request: music.* The host asks for music in the intro that lowers when speaking starts. The plugin can also add stock sound effects if the episode calls for them.

*Fifth request: show notes.* With the edit done, the host asks for a summary of what was said and a draft of show notes, which the plugin produces from the transcript. For earlier episodes, it can also find recordings in the host's Descript drive.